Kenji builds websites as a freelancer and navigates his computer by listening to a screen reader. He has been launching Claude Code with `claude --ax-screen-reader` to get plain text, and he wants to know whether the same choice can live in his settings so that it sits with the rest of his configuration.

It can. Adding this entry to the Claude Code settings turns on screen reader mode:

```
"axScreenReader": true
```

The key is `axScreenReader` and the value is `true`. Screen reader mode is opt-in, and it makes the Claude Code CLI render its interface as plain text, so that a screen reader user can follow what Claude is doing without a terminal layout in the way. Besides the setting and the flag, the environment variable `CLAUDE_AX_SCREEN_READER=1` also enables it.